**Moving configuration from another coding agent into Claude Code**

Someone who has already configured a different coding agent can carry that configuration into Claude Code from the shell, provided they run v2.1.213 or later and have left feature-flag fetching turned on. This route is closed on Amazon Bedrock, Google Cloud's Agent Platform, Microsoft Foundry, and Claude Platform on AWS. The command is `claude import [source]`, which launches an interactive session that executes `/import`. Both `/import` options, `--dry-run` and `--yes`, carry over, so the following line is valid:

```
claude import codex --dry-run
```